When lower memory use matters and a program only needs the raw events of a streamed Claude API response, the Python SDK offers a low-level option in place of the `messages.stream()` helper. The developer calls `client.messages.create()` with `stream=True` and loops directly over the result. Each item is an event with a `type` attribute.

```python
events = client.messages.create(
    model="claude-opus-5-6",
    max_tokens=64000,
    messages=[{"role": "user", "content": "Write a story"}],
    stream=True,
)
for event in events:
    print(event.type)
```